**Finding the right Agent SDK package for your language**

Python developers who want to build autonomous agents with the Claude Agent SDK install a package with a plain, unscoped name: `claude-agent-sdk`. TypeScript developers get the SDK from npm, where the name carries Anthropic's scope as a prefix: `@anthropic-ai/claude-agent-sdk`. The part after the slash matches the Python name.

```bash
uv add claude-agent-sdk                      # Python, using uv
npm install @anthropic-ai/claude-agent-sdk   # TypeScript, using npm
```